**Submit for review** is the Claude Console control that sends an MCP connector's sign-in option to Anthropic in the signing in with Claude beta. Before using it, the developer shows the login page's Claude button to everyone and switches to the organization's default workspace. They open the app from **OAuth apps**, go to its **Settings** tab, click **Submit for review** under **Connectors**, and select the connectors whose servers use this app.